Deon heads engineering at a small software company and has to propose a budget for Claude in Slack. A promotional credit has paid for everything so far, so he has been counting threads by hand in a spreadsheet to guess what each channel would cost.

Claude Tag already reports the number he wants. At `claude.ai/analytics/claude-tag`, the **Spend by channel** table has a **List price** column that shows each channel's list-price spend for the current month, and it includes usage covered by a promotional credit. The usage page at `claude.ai/admin-settings/usage/claude-tag` can't answer the same question, because credit-covered usage isn't counted there and shows as $0.00. Deon should remember that the analytics page refreshes once a day, so today's activity only appears tomorrow.